The content-strategy skill in Anthropic's Small Business plugin notes that Square requires a location ID before sales data can be pulled. It therefore has Claude work in two stages. First, Claude discovers the available locations with this call:

```
make_api_request(service="locations", method="list")
```

Second, Claude fetches the orders for each location that the call returned.